**Forcing a fresh authorization flow in the MCP Inspector**

To make the MCP Inspector web client authorize from scratch on the next connect, wipe the server's stored OAuth credentials. The one-click route discards its tokens and client registration, closes any live session, and revokes the grant except when **Revoke tokens on clear** is off, so a confirmation comes first. That action is **Clear OAuth**, offered on the server's card whether or not it is connected, and as the header icon right of the disconnect button. Tokens and registration can also be removed from OAuth Settings with **Clear stored OAuth state**.